The subpoena-triage skill in Anthropic's claude-for-legal litigation-legal plugin describes itself as inherently defensive, with a respond/object/comply posture. It has Claude read `## Side` in the user's practice profile. The framing stays "subpoena served on us, how do we respond" even when the default side is plaintiff, because plaintiffs also commonly receive witness subpoenas and third-party requests for their own records. If a matter's posture differs from the user's default side, Claude is told to have the user confirm posture before proceeding.